A backend developer has been asked to review the rules that confine an agent's tools before her team runs sessions on its own machines, and she wants to know how the rules file is organized. She is looking at the NVIDIA OpenShell demo in anthropics/claude-quickstarts, under `managed-agents/self-hosted-sandboxes/openshell`. It runs each Claude Managed Agents session's tool calls in a sandbox governed by OpenShell, an open source runtime for agents.

The file she needs is `policy.yaml`, and it has three parts. `filesystem_policy` lists the paths a process in the sandbox can open. `landlock` concerns the Linux kernel feature that enforces those paths. `network_policies` holds the network rules, and the demo has only one, allowing six method and path pairs on `api.anthropic.com:443`. Her questions about file access are answered by the first two parts, and her questions about outbound requests by the third.